Two annotations on a Java class can end up competing for one field of the generated schema. This arises in Claude structured outputs when the class you give the Claude Java SDK carries both Swagger Core annotations (`@Schema`, `@ArraySchema`) and Jackson annotations, and one of each kind supplies a value for the same schema field. The Swagger value loses in that case, and the JSON schema reflects the other. The rule is that Jackson takes precedence.